# Worked example: checking a WebSocket MCP server configuration

A developer is adding a real-time Model Context Protocol (MCP) server to a Claude Code plugin and writes this configuration:

```json
{
  "realtime": {
    "type": "ws",
    "url": "wss://mcp.example.com/ws",
    "headers": {
      "Authorization": "Bearer ${TOKEN}",
      "X-Client-ID": "${CLIENT_ID}"
    }
  }
}
```

She then compares it with the security advice in the server types reference of the mcp-integration skill, which belongs to the plugin-dev toolkit in anthropics/claude-plugins-official.

**The URL.** That reference says network connections should always use HTTPS or WSS (secure WebSocket). The address begins with `wss://`, so it meets the rule even though the `type` field reads `ws`.

**The certificate.** SSL certificates are to be validated, and verification is not to be skipped. She leaves certificate checks in place.

**The token value.** Hardcoding a token is ruled out, and environment variables are the recommended way to supply one. Her `Authorization` header holds the placeholder `${TOKEN}` and no literal secret. The network rules also call for secure token storage, so she reviews where the real value is kept.

**The token over time.** Three further items in the reference cannot be confirmed from the JSON alone. Tokens should be rotated regularly, token refresh should be implemented, and the scopes that the tokens require should be documented. She plans a regular rotation, implements refresh, and writes down which scopes the token in `TOKEN` needs.